**Interleaved thinking**

Interleaved thinking is reasoning that Claude does between tool calls, after it has read tool results. On Claude Sonnet 5.5 with adaptive thinking (`thinking={"type": "adaptive"}`), the model may think before its first tool request and then think again once a tool result comes back, ahead of its next call. Requests to the Claude Messages API need no beta header for this on Claude Sonnet 5.5. The word "may" matters: because the thinking is adaptive, a thinking block is possible at these points but not guaranteed.